**Quick curl to list our org's MCP tunnels on the older Admin API endpoint?**

This request calls `GET /v1/organizations/tunnels` on the Anthropic Admin API:

```bash
curl https://api.anthropic.com/v1/organizations/tunnels \
    -H 'anthropic-version: 2026-10-21' \
    -H 'anthropic-beta: mcp-tunnels-2026-05-19' \
    -H "Authorization: Bearer $ANTHROPIC_API_KEY"
```

It sends no query parameters, so you get the first page of up to 20 non-archived tunnels across all Workspaces, newest first. The endpoint is deprecated: existing integrations keep working with the `mcp-tunnels-2026-05-19` beta header and the `org:manage_tunnels` scope during the migration window, and it will be removed afterward. New integrations should use `/v1/tunnels` on the Claude API with the `anthropic-beta: mcp-tunnels-2026-06-22` header and a WIF token carrying the `workspace:manage_tunnels` scope.